**Q: Starting a new desktop automation project with Claude. I found three computer use types and only one browser type. Which should I build on, and am I missing older browser versions?**

For computer use, `computer_toolset_20260801` is the stable version and takes no beta header. It succeeds two beta versions: `computer_20251124`, which needs the `computer-use-2025-11-24` header, and `computer_20250124`, which needs `computer-use-2025-01-24`. Those earlier versions are available on the models listed for them, and model support varies by version, so check your model before choosing. Computer use is a client tool on the Claude API, so your application executes what Claude requests.

Nothing is missing on the browser side. `browser_toolset_20260801` is the first version of the browser use tool, and it also needs no beta header.